The new key policy at a stock-photo tagging company lists the IAM roles that need the key and nothing else. Its author, who built those roles with the company's own tooling, assumes the policy is finished and wants to flip the Amazon S3 bucket over.

One more permission belongs there. The bucket is customer-owned storage for Enterprise Frontier Safeguards (beta), and S3 Inventory delivers daily reports for it. For those deliveries to work under the new key, its policy has to let Amazon S3 itself call `kms:GenerateDataKey`. The key policy in the setup file from Anthropic already does this, so it serves as the model.

Next, set the bucket's default encryption to the new key, identifying it by key ARN. Confirm that the key satisfies the bucket key requirements for setups made with your own tooling. Registering the bucket again and activating it completes the change.